**Worked example: tightening access on running Claude Desktop devices**

An administrator edits the response from the company's bootstrap server, the HTTPS endpoint that configures Claude Desktop per user. The edit removes one folder from `allowedWorkspaceFolders` and adds an entry to `deniedPluginMcpServers`. The devices run version 20.24353.0.

**Folder removal.** From 20.12914.0, this edit starts to apply before the restart and can interrupt running sessions. Making a folder read-only, or setting `allowedWorkspaceFolders` for the first time, behaves the same way.

**Server denial.** From 20.24353.0, the added entry also begins to apply ahead of the restart. Setting `allowedPluginMcpServers` for the first time, or removing entries from it without adding any, would too. These plugin server edits lose the early start if a new `managedMcpServers` entry is waiting for that restart. On the same versions, setting `disableEssentialTelemetry` or `disableNonessentialTelemetry` to `true` starts early as well.

**The remaining gap.** Each user still sees a restart prompt, because work that is already running can keep its access to folders and servers until the app restarts.

**A user who ignores the prompt.** After the `relaunchEnforcementHours` window ends, the app relaunches on its own. In 20.12914.0 or later, that relaunch holds for up to six hours while a command runs in the foreground of a Terminal tab, an upload is in progress, an artifact has unsaved work, or an import or export is under way. On a Mac, a locked keychain can add up to six more hours. Hours in which the device sleeps aren't counted, and changed settings that depend on the restart wait equally long.

**Closing the gap faster.** With `relaunchEnforcementHours` set to `0`, the app waits for none of these, and users get no time to finish.